**Subagents and programmatic tool calling as context levers**

Subagents and programmatic tool calling are two ways to manage an agent's context in addition to compaction, tool-result clearing and memory. A subagent isolates a piece of work in its own context. Programmatic tool calling keeps large results out of the context window entirely. The Claude Cookbook on context engineering (published March 20, 2026) names both as levers, notes that others exist too, and then concentrates on compaction, tool-result clearing and memory.